A user who asks "is this proof correct", "find a counterexample", "verify this competition proof", "prove this olympiad inequality" or "solve this IMO problem" is using phrases that trigger a competition math solver. Keywords work too: a problem with "competition math", "olympiad", "USAMO", "Putnam" or "IMO" in it counts as a match. Both sets of triggers come from the description of the math-olympiad skill in Anthropic's GitHub repository anthropics/claude-plugins-official.